**Do a skill's injected shell commands run when the prompt is blocked?**

They don't. In Claude Code, a skill can inject shell commands written as `` !`<command>` ``, and they depend on the skill or custom command actually running. If the typed command, for example `/deploy staging`, is rejected as a prompt, neither the command nor its injected shell commands execute. The hook event able to reject it at submission is `UserPromptSubmit`.